Commits, branches, work shared with collaborators and history that has to last all call for version control, such as Git, even when you code with Claude Code. The built-in undo serves a narrower purpose: fast, session-level recovery of files Claude edited. It keeps snapshots for a session's 100 most recent restore points and by default deletes them about 30 days after the session last saved one. Those restore points are Claude Code's checkpoints.